Suppose the code execution tool has created a file in the Claude Files API and your Python program should end up with it saved as `output.txt`. Pass its ID to `client.files.download`, keep the result, and call `write_to_file` on that result with the destination name:

```python
file_content = client.files.download("file_011CNha8iCJcU1wXNR6q4V8w")
file_content.write_to_file("output.txt")
```

Files made by skills are saved the same way, while files you uploaded yourself are not downloadable at all. This uses SDK 0.124.0 or later without a beta header; neither Amazon Bedrock nor Google Vertex AI has the Files API.